**Q: If launch-radar spots a launch that needs a full review memo, how does that work get to another agent in the claude-for-legal setup?**

It travels through a router, because named agents in the managed-agent cookbooks of anthropics/claude-for-legal never call each other directly. When `launch-radar`, or any other agent, needs a second agent, it emits a `handoff_request` in its output. The reference script `scripts/orchestrate.py`, or your own event bus if you use one, routes that request as a new steering event (an instruction sent to a session) to the target session. The reference script applies two checks along the way: it hard-allowlists the targets, and it schema-validates the payloads.